**Download file content** is the endpoint in Anthropic's Compliance API that downloads the binary content of a file referenced in chat messages. It is a GET request whose path holds the file's `claude_file_id` and ends in `/content`:

```http
GET /v1/compliance/apps/chats/files/{claude_file_id}/content
```

The same path without the final segment belongs to Get file metadata, which does not download content.